Amara leads a small engineering team at a podcast production company. Her developers use the partner-built Zoom plugin for Claude, from Anthropic's GitHub repository anthropics/knowledge-work-plugins, and she wants to know which phrasings are tied to its material on Zoom event notifications.

The plugin's `setup-zoom-webhooks` skill, a reference for Zoom event delivery over HTTP, declares five trigger phrases in its front matter:

```yaml
triggers:
  - "zoom webhook"
  - "webhook signature"
  - "x-zm-signature"
  - "event subscription"
  - "recording completed webhook"
```

The phrases cover the general topic, signature checks and event subscriptions. One of them, "x-zm-signature", is the name of the header that carries a Zoom webhook's signature. For Amara's team, which wants to act when an interview's cloud recording is ready, the closest match is "recording completed webhook".